HIPAA readiness on Claude Platform does not cover thinking titles, the short status lines that the Messages API streams in beta while Claude thinks. For an organization that is HIPAA-enabled, sending the `thinking-display-titles-2026-12-01` beta header on any request results in a 400 error. Such an organization leaves the header out and sets `thinking.display` to something other than `"titles"`. Zero data retention is treated differently: titles are eligible for it, with restrictions for Covered Models.